Global-MMLU zero-shot results for Spanish, Brazilian Portuguese, French, Italian and German are given below as percentages of each Claude model's own English score. They compare languages within a model and do not rank the models.

| Language | Claude Fable 5.2 | Claude Opus 5.6 | Claude Sonnet 5.6 | Claude Haiku 5.5 |
| --- | --- | --- | --- | --- |
| Spanish | 99.8% | 99.6% | 99.2% | 98.1% |
| Portuguese (Brazil) | 99.4% | 99.3% | 99.1% | 98.1% |
| French | 99.6% | 99.2% | 99.0% | 97.7% |
| Italian | 99.5% | 99.3% | 99.0% | 97.7% |
| German | 99.5% | 99.1% | 98.8% | 97.4% |